Runnable apps belong in claude-quickstarts, while notebook demos stay in claude-cookbooks. That division between two of Anthropic's GitHub repositories explains why two Slack examples for Claude Managed Agents, Anthropic's hosted agent runtime, ended up in different places. The notebook `slack_data_bot.ipynb`, which wraps a data analyst agent in a Slack bot, remains in claude-cookbooks. The example that runs as an app instead of a notebook, Slack × Claude Managed Agents, was moved to claude-quickstarts.